Priya leads a team of eight backend engineers, and pull requests sit for two days before anyone has time to look for bugs. She wants an automated reviewer that leaves feedback right on GitHub.

Code Review fits this need. It is a managed service that a Claude organization turns on for a chosen set of GitHub repositories. After it is enabled, Claude reviews the pull requests in those repositories and reports its findings in three places: inline comments on the code, a summary in the body of the review, and a check run named **Claude Code Review**. Priya's engineers can read the comments next to the diff or open that check run. The service covers the repositories the organization has turned it on for, so her team's repositories need to be in that set.